**Q: Cleared the sideloaded manifest, still seeing old Claude for Office config. What did I miss?**

Probably the full restart. The `debug` command of the claude-for-msft-365-install plugin says to quit Excel, Word and PowerPoint before clearing, then quit and reopen afterwards. Removing the file or registry entry does nothing until the app re-reads it on launch, and a backgrounded app counts as still running. Confirm that no process lingers by checking Task Manager on Windows, or with this on macOS:

```bash
pkill -f "Microsoft Excel"
```

If the config is still stale after a real restart, the service-side cache hasn't caught up. Wait for it, or redeploy the manifest with a fresh `<Id>`.